**If we enable `OTEL_LOG_MANAGED_SETTINGS=1`, I figured environment variable names get hidden along with their values. Do they?**

No, the names are visible. In the `managed_settings.settings` attribute of Claude Code's `claude_code.managed_settings_resolved` event (v2.1.274 or later), the entry names of maps, including `env` variable names and plugin IDs, are exported unchanged, while `env` values become `"[REDACTED]"`.

Other containers follow their own rules. A list retains its number of entries, and each entry is redacted by the usual rules. A setting whose entries the schema leaves untyped, `vimInsertModeRemaps` for instance, collapses into one `"[REDACTED]"`. For `sandbox.ignoreViolations`, you get a list made of its path lists, and the command patterns are dropped.